Getting a stuck self-hosted session moving again in Claude Managed Agents requires putting its failed work back in the queue. The situation is a `session.status_idle` event with the stop reason `requires_action` and no pending tool confirmation or custom tool call, which shows that the worker failed the item it claimed. The client reports the condition instead of looping, and the worker host gets repaired. After that, this TypeScript call re-queues the work:

```ts
await client.beta.sessions.events.send(session.id, {
  events: [{ type: 'user.interrupt' }],
})
```

The event that does the re-queuing is `user.interrupt`.